Whether a patent is still in force is a call reserved for an attorney, even when the patent looks expired, abandoned or unenforceable on a first review. A triage memo can note that appearance but cannot settle it. This division of responsibility is written into the next-step guidance of the `fto-triage` skill, which performs first-pass freedom-to-operate triage in the ip-legal plugin of Anthropic's claude-for-legal repository.